**Q: I'm an estimator. If rfq-to-quote couldn't use the older model I named and built from the drawing instead, how would I find out?**

Claude says so in one line that names both paths. In Claude for Manufacturing's rfq-to-quote skill, Path B adapts a different part's model and C2 builds from the drawing. The fallback wording is: *"Path B: PN-4402-A model not on file; built from the drawing as C2."* The estimate is emitted as:

```
geometry_path: C2
origin: built_from_drawing
base_model_ref: null
```

The fallback and its reason appear as the first entry in `questions_for_estimator`. Labelling the line as B would tell you that a prior part's proven geometry was reused when it was not.